**Schema problem or runtime problem: how do I tell them apart from the logs in self-hosted Claude Managed Agents?**

Two logs split the work. The migration log covers the database schema change that runs before your servers start, and the server log covers what happens afterward.

On Docker Compose, one command prints both. Run it in the Compose directory, where `docker-compose.yml` is:

```bash
docker compose logs migrate cma-server
```

On Kubernetes, this prints the end of each server's log:

```bash
kubectl -n cma-server logs -l anthropic.com/role=server --prefix --tail=20
```

Switch to `--tail=-1` when you need to search the whole server log. The Kubernetes migration log comes from `kubectl -n cma-server logs job/$server-migrate`, with `$server` set to the name of your server's Deployment.